`<workspace>` is the segment of a Claude Managed Agents Console link that identifies the workspace, as in `https://platform.claude.com/workspaces/<workspace>/deployments`. The launch-your-agent skill tells Claude to fill it with `default` until the workspace is known. That value resolves when the API key lives in the default workspace. Otherwise Claude adds a one-time note to switch workspaces with the picker, pointing out that Settings → API Keys shows which workspace the key belongs to. After the founder pastes any Console URL, Claude is to lift the workspace ID from it and use that ID in every later link.